**An exception that doesn't override the administrator's block**

Priya, a contractor, needs Claude Code to check a port number in her project's `.env`, but the read is denied. Her client's administrator put `Read(./.env)` in the deny list of managed settings. Priya added `Read(!.env)` to `.claude/settings.json`, then tried passing it in `--disallowedTools`, and the file stayed blocked both times.

Claude Code is working as designed. A deny or ask pattern that starts with `!` is a gitignore negation, an exception carved out of earlier rules, and it reaches only rules from the same source. A `Read(!.env)` in project settings or in `--disallowedTools` doesn't cancel a `Read(./.env)` deny from managed settings or from any other settings file.

An exception has to sit in the same source as the rule it narrows, listed after that rule. For Priya, any change has to happen in the managed settings.